**Customizing a plugin skill in Claude Cowork**

A plugin skill such as `/incident-response` from the Engineering plugin is a starting point in Claude Cowork. It can be customized with a team's own practices and expertise, or finished work can be saved as a new skill. One prompt offers both routes:

```
Make what we've done in this task so far into a skill, or edit the /incident-response skill with my feedback.
```

After a few minutes of conversation, the skill runs with those standards.